Some tool-related blocks in a Claude API response are requests for work, while others are mostly a record of work already done. A request for the application to run a client tool comes as `tool_use`. The record concerns tools that Anthropic executes, such as `web_search`, and shows what ran and what was returned. It may describe unfinished execution, mainly when the turn includes a client tool call too or when the loop has paused (`pause_turn`). That record takes the form of `server_tool_use` blocks.